The diffstat in an `F<n>.md` patch note from the Claude Security plugin for Claude Code summarises which files a diff changed, and it has fixed conventions for three cases. A rename is shown as `old => new`. A change to a file's permissions is named beside that file's path. A binary file has its size given as `(binary)`.